**Annotated change request: network access for a claude.ai Enterprise rollout**

*Requested:* "Staff need claude.ai (Enterprise plan) and Claude Console from the office network, which restricts outgoing traffic. Please allow Anthropic's outbound IP addresses, since our traffic is going out."

*Reviewer's note 1, direction.* The request names the wrong list. Anthropic labels addresses from its own position. Its outbound addresses are where its connections to our systems originate, so we'd see them as incoming. Our outgoing traffic to claude.ai, Claude Console and the Claude API goes to its inbound addresses.

*Reviewer's note 2, approved destinations.*

```text
160.79.104.0/23
153.61.224.0/22
2607:6bc0::/48
```

The first two are IPv4 and the third is IPv6.

*Reviewer's note 3, sign-in.* Both web products load resources from other hosts, which these ranges leave out. One is the hCaptcha browser check during sign-in; if we block it, sign-in can fail. Approved in addition: `hcaptcha.com` and `*.hcaptcha.com`.

*Reviewer's note 4, outbound list.* No action. Those ranges matter only where a firewall or IP allowlist restricts connections from Anthropic services, such as MCP connectors. Nothing in this request involves such a restriction.

*Reviewer's note 5, scope.* This approval doesn't open a path for API requests on Claude Platform on AWS or Claude Models on Google Cloud (Anthropic managed). Those requests go to the cloud provider's endpoint, and the inbound ranges don't apply to them.